**Reference card: Managed Agents data handling, endpoint by endpoint**

Claude Managed Agents, which is in beta, has one data handling status with two parts: eligibility for zero data retention (ZDR) and eligibility for HIPAA. Three endpoints come under it, and the answer is the same for each.

| Endpoint | ZDR | HIPAA |
| --- | --- | --- |
| `/v1/agents` | Not eligible | Not eligible |
| `/v1/sessions` | Not eligible | Not eligible |
| `/v1/environments` | Not eligible | Not eligible |

**Reading the ZDR column.** A single exception exists: self-hosted Managed Agents under Legacy ZDR. Both halves of that phrase are conditions. A setup has to be self-hosted and has to be under Legacy ZDR, and any other use of Managed Agents is not eligible for ZDR.

**Reading the HIPAA column.** This column has no matching exception. The ineligibility reaches all Managed Agents sub-features. That includes agent configurations, the reusable and versioned definitions that bundle a model, a system prompt, tools, MCP servers and skills.

**What a session keeps.** A session is what you start, by referencing an agent's ID, to run tasks with that agent. Sessions are stateful resources. A session's transcript stays in place until you delete it, so removal is an action that you take.

**Quick lookup.** Given a request path, check whether it is one of the three endpoints in the table. If it is, the HIPAA answer is "Not eligible". The ZDR answer is also "Not eligible" unless the deployment is self-hosted Managed Agents under Legacy ZDR.